A machine configured for both Claude Platform on AWS and Microsoft Foundry will have the Anthropic CLI (`ant`) choose the AWS settings, provided nothing higher in the order matches first. Claude Models on Google Cloud (Anthropic managed) would outrank both, Amazon Bedrock would rank below both, and the active or default profile on disk comes after all four. These platform checks follow the Workload Identity Federation variables in the first-match-wins credential order. Foundry needs `ant` 2.6.0 or later, and Bedrock needs 2.15.0 or later.